`ServerName:tool_name` is the format that an Agent Skill should use whenever its instructions mention an MCP (Model Context Protocol) tool. An Agent Skill is a directory of instructions, centered on a `SKILL.md` file, that Claude loads when it becomes relevant. The part before the colon names the MCP server, and the part after it names a tool within that server. This combined form is called a fully qualified tool name, and Skill authors should always write it in full to avoid "tool not found" errors.

```markdown
Use the GitHub:create_issue tool to create issues.
```